**Q: Moved from a VM to Azure Container Apps, and my IMDS call for the Claude API's Entra token stopped working. Did I break something?**

No. The Azure Instance Metadata Service isn't reachable on App Service, Functions or Container Apps. To get the managed identity token for Anthropic's Workload Identity Federation there, send a GET to the URL in `IDENTITY_ENDPOINT`. In Python:

```python
import os
import requests

response = requests.get(
    os.environ["IDENTITY_ENDPOINT"],
    headers={"X-IDENTITY-HEADER": os.environ["IDENTITY_HEADER"]},
    params={"api-version": "2019-08-01", "resource": "api://<APP_ID>"},
    timeout=5,
)
response.raise_for_status()
token = response.json()["access_token"]
```

`<APP_ID>` is the client ID of the app registration representing the Claude API audience. When the resource has multiple user-assigned identities, add `client_id=<IDENTITY_CLIENT_ID>` to the params to select one.